Your first day with Claude Code follows three steps: install Claude Code, sign in, and ship a first change. Claude Academy describes this sequence as the path from zero to a working session and links to a guide for it on code.claude.com under the title "Your first day." Claude Code is Anthropic's agentic coding tool for the terminal.